**My IAM policy for Claude Platform on AWS allows `List*` and `Create*` on our workspace ARNs. That covers the rate limit increase actions, right?**

It doesn't. `aws-external-anthropic:ListAccountRateLimitIncreaseRequests` and `aws-external-anthropic:CreateAccountRateLimitIncreaseRequest`, the actions behind the Claude Console's **Request higher limits** form, are account-scoped. Each must be allowed by a statement whose resource is the wildcard:

```text
"Resource": "*"
```

A statement aimed at workspace ARNs grants neither action, and a `List*` or `Create*` wildcard in it changes nothing.

The `AnthropicFullAccess` managed policy includes both. With any other policy, the remaining AWS managed policies included, open the policy document and confirm that each action is allowed by a `"Resource": "*"` statement.